**We've got a mix of old and new Claude Desktop versions out there. Do I need to wait until everyone upgrades before adding a newer key to our bootstrap response?**

You can add it now. A Claude Desktop version that predates a key's availability ignores that key when it shows up in the JSON from your bootstrap server (the endpoint returning each user's configuration), so a response can safely carry keys ahead of a fleet upgrade. The setting has no effect on those older installs until they update.

To learn when a key became available, check the configuration changelog, or read the key's `x-availableInVersion` annotation in the bootstrap schema, which names the first release that reads it. The app also sends `Claude/<version>` in the request's `User-Agent` header if you prefer to vary responses by version.